**I figured the setup token could just stay around for next time. Do I need to touch it after switching our MCP tunnel to the new CA?**

It should be revoked. The last step of switching a Claude Enterprise install to a certificate authority (CA) that setup added covers the token as well as the old CA. Have an Owner (Owner or Primary Owner) open the tunnel's page from **Organization settings > Tunnels** in claude.ai and revoke each setup token that you got for this install under **Setup tokens**, skipping any already revoked. On Helm, also delete any `tunnel-setup` Secret:

```bash
kubectl -n mcp-tunnel delete secret tunnel-setup --ignore-not-found
```

Keep the separate `mcp-tunnel` Secret, which holds the CA. Research preview tunnels need release 3.0.0 or later.